Comparing a company with its industry peers on the basis of its QuickBooks financial data is the purpose of one skill for Claude, and that skill applies only if the figures are drawn from the user's own connected QuickBooks account. Its name is industry-benchmark. The Claude marketplace includes it in "[Retiring] Intuit QuickBooks", a retiring connector that leaves the directory on Dec 22, 2026.